**Q: As I understand it, I can ask Claude for Manufacturing to remove a commercial rate we entered during setup, and it checks with me before doing so. True?**

A: True. In the plugin's `onboarding` skill, "clear our rates" or "remove the labour rate" sets the named rates to "not set", and this happens only after an explicit yes from you, the same approval that a rate update needs. The skill also tells Claude to spell out the consequence by saying which lines each cleared rate will block from then on. These are the rates captured in Step 10 (labor rate, burden rate, margin rules, downtime cost per hour) so that `quote-build` and `daily-production-report` can price without asking again.